Over a year, a robotics team built up a `settings.json` for Claude Code with hooks and environment variables. Their engineering manager wants to apply it to the whole organization and fears having to learn a new format.

Server-managed settings, available on Claude for Teams and Claude for Enterprise plans, are entered as JSON by an Owner or Primary Owner at **Organization settings > Claude Code > Managed settings** in the claude.ai console. They support all settings available in `settings.json`, including hooks and environment variables. Managed-only settings are supported too, such as this one, which limits which permission rules from developers' settings apply:

```json
{
  "allowManagedPermissionRulesOnly": true
}
```

The exception is a short list of settings restricted to OS-level policy delivery, which server-managed settings don't support. The manager should compare the team's file with that list of current limitations before saving.